**Checklist: reusing an existing system prompt on Claude Fable 5.1**

A system prompt carries assumptions about the model it was written for. Before pointing a Claude API research assistant at Claude Fable 5.1, go through these three checks.

**1. Update the identity line.** An application that wants Claude to identify itself correctly states who the assistant is and which model is running. The pattern, shown for Claude Opus 5.6, is:

```text
The assistant is Claude, created by Anthropic. The current model is Claude Opus 5.6.
```

Replace the name at the end with Claude Fable 5.1, since the line should carry the name of the model you actually use.

**2. Look for a strict anti-Markdown block.** Such a block is often wrapped in `<avoid_excessive_markdown_and_bullet_points>` tags. It demands flowing paragraphs, keeps Markdown mainly for inline code, code blocks and simple ## and ### headings, discourages bold and italics, and permits lists only when items are truly discrete or the user asks for a list. It gives fine control, yet on some models it removes structure that the content needs. Claude Fable 5.1 uses little formatting to begin with, so delete the block or swap in a shorter formatting rule.

**3. Search for instructions that silence updates.** A progress update is a short note to the user between tool calls. Claude Fable 5.1 tends to write few of them during long tool-calling turns. The fix has two steps, in order: take out any instruction that holds updates back, and then request updates explicitly.

| Found in the old prompt | Action for Claude Fable 5.1 |
| --- | --- |
| Another model's name | Change it |
| Strict anti-Markdown block | Remove or shorten it |
| Rule against interim messages | Remove it, then ask for updates |